A brand manager asks Claude to build a deck with reusable frames for a title page, a section divider and a table page. She will pass the file to a designer and wants to describe accurately what is inside.

The `pptx` skill in Anthropic's anthropics/skills repository flags a misleading name in the `pptxgenjs` library. Despite what it is called, `defineSlideMaster()` creates a slide layout, not a master. Each call produces one `slideLayoutN.xml` file, and all of them sit under a single master that cannot be changed. Three calls for her three frames therefore yield three layouts beneath that one master. The skill tells Claude to call them layouts when talking to the user, which matches what the file contains.